**Amazon Bedrock user, about to switch to Claude Opus 5.6. Is data retention a fresh per-model opt-in there? And what about GovCloud?**

Don't assume that each model starts from a blank setting. On Amazon Bedrock, data retention that your account already turned on for another model can also apply to Claude Opus 5.6. The model requires 30-day data retention unless your organization is eligible to use it with zero data retention (ZDR), and that requirement applies on cloud platforms too, so you might still need to turn retention on.

Review the Amazon Bedrock data retention rules before you switch. They include who can use Claude Opus 5.6 in AWS GovCloud (US), so confirm that point first if you plan to call the model there.